# Briefing: connecting your own systems to storefront-mcp-server

**Subject.** storefront-mcp-server in the `anthropics/commerce-agents` repository is the reference MCP server for the shopping agent hosted on Managed Agents.

**Where your code goes.** Calls travel from the hosted agent, as MCP over streamable HTTP, to `storefront_mcp_server.py`, from there to a `StorefrontBackend`, and finally to your systems. The backend is the last link before your data, and it is the piece you supply.

**How to supply it.** Import `build_server`, pass instances of your own backend and memory store classes, and run the result with the streamable HTTP transport:

```python
from storefront_mcp_server import build_server

server = build_server(backend=MyStorefrontBackend(), memory_store=MyMemoryStore())
server.run(transport="streamable-http")
```

Two further inputs are available. A `ShoppingAgentConfig` carries caps and memory settings, and a `memory_write_filter` can be passed as well. For the rules applied by the executor, the component that runs the tools, consult `docs/safety.md`.

**How to expose it.** The README says to place the server behind HTTPS and to register its credential in a Managed Agents vault. It names two options: issue one vault credential for each customer session, or use a service credential along with a signed customer claim that your gateway verifies on every request.

**How the server is tested.** The test suite opens an in-memory MCP session and exercises the storefront tools:

```bash
pytest shopping-agent/managed-agents/storefront-mcp-server/tests
```